# Code review: rebuilding a Cowork session timeline in Python

A teammate exported Cowork OpenTelemetry events from the organization's collector (monitoring is a Team and Enterprise feature) and flattened each event's attributes into a Python dictionary. The submitted code orders one session's events like this:

```python
timeline = sorted(events, key=lambda e: e["event.sequence"])
```

**Blocking: the sort key is wrong.** `event.sequence` is a counter for breaking ties between events with the same `event.timestamp`. A Cowork session can stop between prompts, for instance when a task sits idle or Claude Desktop restarts. On resuming, it has the same `session.id`, but the counter begins again. A later event can therefore hold a smaller number than an earlier one, or a duplicate. Sort on the ISO 8601 timestamp first:

```python
from datetime import datetime

def order(e):
    return (datetime.fromisoformat(e["event.timestamp"]), e["event.sequence"])

timeline = sorted(events, key=order)
```

**Suggestion: group by prompt.** One user prompt may lead Cowork to make multiple API calls and run several tools. All events produced while handling it share a `prompt.id`, a UUID v4, so a filter on that value shows everything the prompt triggered:

```python
def for_prompt(events, prompt_id):
    matches = [e for e in events if e.get("prompt.id") == prompt_id]
    return sorted(matches, key=order)
```

**Note: treat trace fields as optional.** On third-party deployments, the beta `otlpTracesEnabled` setting turns on OpenTelemetry trace export. With it enabled, events emitted during prompt processing also carry `trace_id` and `span_id`, which tie them to the session's trace spans in the observability backend. The script should not require those fields.